**Our cost tracker multiplies every token by the rate of the model in the request. Will that still hold once we enable refusal fallbacks?**

No. With the Claude API's beta server-side `fallbacks` parameter, a declined request is re-run on another model, and that rescue bills at the fallback model's own rates. If `claude-fable-5-2` declines and `claude-opus-4-8` picks up, the rescue is priced as Claude Opus 4.8 usage, whatever model your request named first. Cache repricing is applied automatically.

The declined attempt can cost money as well. A decline that happens mid-stream, after output has started, is billed at normal rates. A decline before any output is a separate case, covered in [How refusals are billed](https://platform.claude.com/docs/en/build-with-claude/refusals-and-fallback#how-refusals-are-billed).